The S&P Global tear-sheet skill, part of a partner-built plugin in Anthropic's anthropics/financial-services repository, sets a default page length for each of its four audiences. Equity Research gets 1 page, because density is the convention. IB / M&A (investment banking), Corp Dev (corporate development) and Sales / BD (business development) each get 1-2 pages. The user can override any of these defaults. If content exceeds the target, the reference file for that audience specifies which sections to cut first.